Every night, a script that Hannah maintains calls Claude Code to rebuild a documentation site and report back. She wants to know what happens to work still running in the background once Claude has produced its answer.

Her script uses the `-p` flag, which runs Claude Code in non-interactive mode. In that mode, Claude Code can wait after the result for a background command that the main conversation started. Commands started by a background subagent, a helper Claude spawned to work in its own context window, are treated differently: when the `-p` run exits, Claude Code stops them. A `-p` run also counts as unattended, so background commands in it have a time limit. If the site build must have a chance to complete, Hannah should word her prompt so the main conversation launches it rather than a background subagent.